The traces from a used-car valuation agent look lopsided. Running on Claude Opus 4.6 with a fixed reasoning budget, it thinks once, then calls the listings, mileage and auction-price functions with no further reasoning in between. Adding the `interleaved-thinking-2025-05-14` beta header, which a colleague uses on Claude Haiku 4.5, is the developer's first idea.

That idea doesn't fit this model. Interleaved thinking is Claude reasoning between tool calls about each result, and on Claude Opus 4.6 (`claude-opus-4-6`) only adaptive thinking provides it. Manual extended thinking, the legacy mode with `budget_tokens`, does not interleave there.

The fix in a Python request to the Claude API is to change modes:

```python
# Manual: no interleaving on Claude Opus 4.6
thinking={"type": "enabled", "budget_tokens": 10000}

# Adaptive: interleaves automatically
thinking={"type": "adaptive"}
```

Thinking is off by default on Claude Opus 4.6, so the `thinking` parameter must be set. In adaptive mode, `output_config: {"effort": "medium"}` or another effort level steers depth.